**Where to import tool failure and annotation helpers from**

A Python MCP tool may need to report a real failure to Claude, because a message returned as a plain string comes back as a successful result. It may also need to declare whether it reads or changes data. In version 2 of the MCP Python SDK, the `mcp.types` module supplies the annotation class, `ToolAnnotations`, while `mcp.server.mcpserver.exceptions` supplies the exception to raise, `ToolError`. Both imports belong at the top of `server.py`:

```python
from mcp.types import ToolAnnotations
from mcp.server.mcpserver.exceptions import ToolError
```